**Normalizing tool results for our dashboards**

Our logs of Claude Messages API traffic mix three styles of `tool_result` block: bare ones, ones with `is_error: true`, and newer ones with `status`, which came in when we adopted async tools. How should I bucket them?

**Answer:** Fold the older styles into the `status` values. A block that has neither `status` nor `is_error` means the same as `status: "completed"`. A block with `is_error: true` means the same as `status: "failed"`, a call that ended with an error. That leaves `status: "running"` as its own bucket, for a call that is still in progress and accepts more results.

If your normalizer also writes blocks back into requests, pick one field per block. `status` and `is_error` can't appear together, and `is_error: false` counts.